**Decision guide: does the RT (Request Tracker) plugin for Claude cover the task?**

The questions below match common ticket tasks against what the RT (Request Tracker) plugin supports, according to its Claude marketplace listing. The plugin is an MCP server, which supplies Claude with named tools for working with RT (Request Tracker).

**Is the task to find tickets or read them?** The plugin supports ticket searches with TicketSQL. It also supports reading the details of a ticket and the history of that ticket.

**Is the task to open a ticket or change one?** Both creating and updating are supported.

**Does that ticket involve more than basic values?** Four kinds of ticket data are named as supported during creation and updates: date fields, links, custom roles and custom fields.

**Is the task to write on an existing ticket?** Adding comments is supported, and so is adding replies.

**Is the task about a queue or a person rather than a ticket?** The plugin can look up queues, and it can look up users.

**Does the task involve attachments?** The server has three tools for them:

```
get_ticket_attachments
get_attachment
save_attachment
```

A task that combines several of these needs, such as searching with TicketSQL, reading the history of a result, updating a custom field and saving an attachment with `save_attachment`, stays within what the plugin supports.